Some apps want a single call to the Claude API to cover both the first attempt and, if a safety classifier declines it, the retry on a different model. The API can carry out that retry within the same request. Two conditions come with this option: it is in beta, and the models a developer names must be permitted ones. Of the three ways to retry a refusal elsewhere, this one is server-side fallback.